**Decision Guide: Which Resend Connector Feature Fits the Job?**

The Resend connector in the Claude marketplace covers several features that sound alike. These questions separate them.

**Should an automation start for a particular contact?** Send an event. The connector sends events that trigger automations for a contact, and it can create, update and remove the event definitions. The automations themselves can be created, listed, retrieved, updated and removed.

**Is the goal to check what an automation has done?** Review its runs. The tool `get-automation-runs` belongs to this feature.

**Are notifications about events needed?** Use a webhook. Webhooks exist for event notifications, and the connector can create, list, get, update and remove them. Sending an event sets off an automation, whereas a webhook provides the notification.

**Is the task about mail that has arrived?** Use the received-email features. The connector lists inbound emails and reads them, and it lists and downloads the attachments that came with them.

**Is the task to group an audience or to manage subscriptions?** A segment is a division of the audience, and a topic is something contacts subscribe to. Segments can be created, listed, retrieved and removed. Topics have those operations plus update, which Resend's listing does not name for segments.

**Is a Resend API key needed or no longer wanted?** The connector creates, lists and removes API keys, and `create-api-key` is the tool for making a new one.